Before generating a credential for the Claude Compliance API, list each endpoint the client will call and the scope it takes. A client that reads the Activity Feed now and roles later would use `read:compliance_activities` for the first and `read:compliance_org_data` for the second. If only the first is picked, the roles call returns a 403 `permission_error`, and the second scope can be obtained only on a new key. The reason is that Compliance Access Key scopes are immutable after creation.